**Why widget broadcasts stay inside one conversation by default**

Messages that an MCP App widget posts on a `BroadcastChannel` are normally confined to one Claude conversation. The channel is restricted to a single origin, and in the default setup Claude builds the iframe's origin from two things, the conversation and the connector. That default applies as long as the app's resource omits the setting that governs the reach of the origin, which is `_meta.ui.domain`.